Making 400 errors disappear is different from keeping Claude's earlier reasoning. When a Claude API integration on a model with preserved thinking, such as Claude Fable 5.2, edits content it already sent, the later `thinking` blocks stop matching. Having the API discard them hides the failure, yet the reasoning they held is lost with no error to signal it. That trade is why dropping mismatched blocks, the `drop_block` option, is no repair and is described as a stopgap in the Claude Fable 5.2 migration guide.